A customer may be running a Zoom SDK that is several versions old, the releases between that version and the latest may contain breaking changes, or someone may need an upgrade plan that can be defended version by version. These are the cases listed under "Use This When" in the SDK Upgrade Workflow, a reference file of the partner-built Zoom plugin in the anthropics/knowledge-work-plugins GitHub repository.